At a university lab, Dae-won maintains one Terraform project for the group's Anthropic setup. Most of it runs under his usual login, but a few items must be created under a separate login that the research team uses.

The Anthropic Terraform provider handles a second credential through a second `provider "anthropic"` block. The extra block has an `alias`, which gives it a name, and a `profile`, which names the `ant` CLI profile to use. Dae-won logs that profile in with `ant auth login --profile research` and adds the block:

```terraform
provider "anthropic" {
  alias           = "research"
  organization_id = "00000000-0000-0000-0000-000000000000"
  profile         = "research" # ant auth login --profile research
}
```

The zeros stand in for the real organization ID. On each resource that should use this credential, he sets `provider = anthropic.research`.